Priya runs IT for a logistics firm and wants every laptop to use the same model when Claude checks whether an action is safe to run on its own. Her workaround was an environment variable on each machine.

Her firm has a third-party (3P) deployment of Claude Desktop, which uses the organization's own model provider. For these deployments, v5.11492.0 (2026-11-12) added `autoModeClassifierModel`, which chooses the model for Auto mode's built-in safety check in Code and Cowork. Priya needs this setting because, from that version, a device's `CLAUDE_CODE_AUTO_MODE_MODEL` environment variable no longer counted in Code.

If she leaves `autoModeClassifierModel` unset, Claude Code chooses the model. The setting also has a limit: actions that her provider reviews itself don't use it.